A platform engineer named Mateo runs a gateway that sits between several Model Context Protocol (MCP) servers and his company's clients. He wants to know which single method of arranging tools will become "the official one" so that he can build it once and move on.

No such method has been chosen by the MCP Progressive Disclosure Working Group, which studies how to organize MCP primitives (Tools, Resources, Prompts, Tasks) beyond flat lists. The group avoids picking one canonical pattern early. Its work has three parts: it documents diverse requirements from clients, servers and gateways, it supports reference extensions of varied organization strategies, and it feeds recommendations into the SEP process, the route through which its proposals for protocol changes flow. Gateways are one of the three sources of requirements, so Mateo's constraints are material that the group sets out to document.